In language models, a hallucination is generated text that gets a fact wrong or conflicts with the context the model was given. Advanced models are not exempt: Claude can sometimes produce such text too. The cost falls on whatever is built on top of the model, since an AI-driven solution becomes less reliable when its output can't be trusted to match the facts or the supplied material.